**How many requests were canceled, and which ones?**

After canceling a batch of requests with the Claude API's beta Cancel a Message Batch endpoint, these two questions are answered in different places. To learn which specific requests were canceled, go through the batch's individual results. To learn just how many, no such pass is needed, because the Message Batch reports the total itself: it is the `canceled` number inside the `request_counts` object.